Comparing two tokens side by side, an engineer on a theater's subtitle-prompter project sees that a teammate's contains the service account's address and his own does not. Both came from the same Compute Engine instance, and both are meant for signing in to the Claude API.

His request left out `format=full`. In Workload Identity Federation (WIF), the Anthropic federation rule matches on the token's `email` claim together with `sub`, and `format=full` is what makes the metadata server's response carry `email`:

```text
GET http://metadata.google.internal/computeMetadata/v1/instance/service-accounts/default/identity?audience=https://api.anthropic.com&format=full
Metadata-Flavor: Google
```

The gcloud CLI offers an alternative way to fetch the token, using the `--include-email` flag:

```bash
gcloud auth print-identity-token \
  --audiences="https://api.anthropic.com" \
  --include-email
```

Either way, the decoded payload should show an `email` value such as `inference-worker@my-project.iam.gserviceaccount.com`.